**Bounce, slide and particle burst compared (slack-gif-creator skill)**

Three animation concepts in Anthropic's slack-gif-creator skill, from the anthropics/skills GitHub repository, move things across the frame of a Slack GIF. They get their positions either from easing or from velocity. Easing means smooth motion in place of linear motion, and the skill supplies it through `interpolate()` in `core.easing`, which takes a progress value `t` from 0.0 to 1.0:

```python
from core.easing import interpolate

t = i / (num_frames - 1)
y = interpolate(start=0, end=400, t=t, easing='ease_out')
```

| Concept | What moves | Easing | Per-frame update |
|---|---|---|---|
| Slide | One object, from outside the frame bounds to its target location | `ease_out` for a smooth stop, `back_out` for an overshoot | Position from `interpolate()` |
| Bounce | One object that falls and bounces | `ease_in` for the accelerating fall, `bounce_out` for the landing | Gravity raises the y velocity each frame |
| Explode/particle burst | Many particles radiating outward | None named | `x += vx`, `y += vy`, `vy += gravity_constant` |

A slide is described through easing alone, so the choice to make is how it ends: `easing='ease_out'` settles smoothly, while `easing='back_out'` overshoots.

A bounce uses both approaches. It pairs `easing='ease_in'` on the way down with `easing='bounce_out'` at the landing, and it applies gravity by increasing the y velocity from one frame to the next.

An explosion is described through velocity. Each particle is generated with a random angle and a random velocity, is moved by its `vx` and `vy` on every update, and is pulled by a gravity constant added to `vy`. The particles also fade out over time as their alpha, or opacity, is reduced.